A computer science student with no budget for tools signed up for a coding assistant's no-cost tier and wondered which model was answering his questions when he had not chosen one. The assistant was Cody, made by Sourcegraph. According to Anthropic's Sourcegraph case study, Claude 3 Sonnet served as the default large language model for Cody's free plan, so it was the model he got without changing anything. The case study credited Claude 3 Sonnet with improved coding abilities and two times the speed of Anthropic's previous model, Claude 2.1. That speed applied to what he used directly: Claude 3 Sonnet delivered Cody's chat and command responses at twice the speed of its predecessor, which the case study said further accelerated the coding process.